**Glossary: names you meet in C# code for Claude Message Batches**

These entries cover the Message Batches API as the Anthropic C# SDK exposes it under `client.Messages.Batches`, where `client` is an `AnthropicClient`. A batch is a group of requests submitted in one call and read back afterward.

**`Create`.** Submits the batch. It is called with `await` and returns a batch object.

**`ID`.** A property of the batch object that `Create` returns. The value `batch.ID` is what `Retrieve` and `ResultsStreaming` both take as their argument.

**`Retrieve`.** Fetches the batch again so that its current `ProcessingStatus` can be checked. Like `Create`, it is awaited: `batch = await client.Messages.Batches.Retrieve(batch.ID);`.

**`Results`.** Not a method of the C# SDK. Writing `client.Messages.Batches.Results(...)` is a common slip; see `ResultsStreaming`.

**`ResultsStreaming`.** The method that delivers a batch's results. It is read one item at a time with `await foreach`, and the items may turn up in any order.

```csharp
await foreach (var item in client.Messages.Batches.ResultsStreaming(batch.ID))
{
    Console.WriteLine(item.CustomID);
}
```

**`CustomID`.** The label that you gave a request on submission, which comes back on the matching result item.

**`Result`.** The property of a result item that holds the outcome of that one request.

**`TryPickSucceeded` and `TryPickErrored`.** Methods on `item.Result` for a request that produced a message and for one that failed.

**`TryPickCanceled` and `TryPickExpired`.** The two further methods on `item.Result`. The first matches a request that was canceled, and the second matches a request that expired.